Added timing instrumentation for a Claude API project has two acceptable locations. The usual one is the eval's runner, the program that executes the project's quality evaluation. The alternative applies where the application has no logging of its own: there the timing code sits behind a flag. Either placement matches how settings that are only being measured are handled, which also stay in a test runner or behind a flag.